# Running a plugin eval suite in Claude Code

An eval suite for a Claude Code plugin is a set of cases, each a realistic prompt with one or more pass/fail graders, kept in an `evals/` directory inside the plugin. The `claude plugin eval` command (Claude Code v2.1.269 or later) executes that suite. Three kinds of input shape a run. The target argument selects the plugin and the cases. The `--allow-tools` option grants tools beyond the read-only set. The remaining options govern run count, models, cost and output. Each run is a real model call, counted against your plan's usage or your API bill.

In everyday work you stand in the plugin root and pass that directory as the target:

```bash
claude plugin eval .
```

Every case under the eval directory runs with that plugin loaded. Leaving the target off treats the current directory as the path.

A narrower run is possible in two ways. Pointing the target at one `prompt.md` or `case.yaml` file runs only that case, and the plugin that encloses the file is loaded for it. Alternatively, keep the directory target and filter: `--case <glob>` matches case names, and `--tag <tag>` keeps a case that carries any of the tags you list.

```bash
claude plugin eval evals/changelog-from-diff/case.yaml
claude plugin eval . --case "changelog-*"
claude plugin eval . --tag smoke
```

Argument order matters. `--tag`, `--allow-tools` and `--disallow-tools` each accept a list, and `--json` accepts an optional path, so a target written after any of them is consumed as that option's value. Write the target ahead of all four.